A performance engineer worries that an agent visiting thousands of different HTTPS sites will burn CPU on cryptography each time it reaches a new hostname. The agent's traffic passes through srt-proxy, the standalone HTTP proxy of Anthropic's Sandbox Runtime, which terminates TLS on every CONNECT tunnel and so needs a leaf certificate (the certificate for one server name) for the names a client visits. The proxy keeps leaf certificates for the 256 most recently used names. All of them share one key. Because of that, a new name costs a signature, not a key generation, and the number of certificates kept stays at 256 however many sites the agent visits.